**Which calls `confirm` should gate (browser toolset, Anthropic Python SDK)**

The `confirm` callback of `browser_toolset_20260801`, used through `client.beta.messages`, sees the member tool, its input and the tab's URL. It does not see what a click does. Have it ask a person for `javascript_exec` and `file_upload` everywhere. On sites where purchases, messages or accepting terms can happen, have it also ask for clicks, `type`, `key` and `form_input`.

```py
def confirm(context: BetaConfirmContext) -> bool:
    always = context.member in {"javascript_exec", "file_upload"}
    acting = "click" in context.member or context.member in {"type", "key", "form_input"}
    if always or (acting and is_sensitive_site(context.tab_url)):  # your check; tab_url may be None
        return ask_person(context)  # your prompt, with invisible characters escaped
    return True
```